**Q: I followed the environment variable setup for Microsoft Foundry and the Claude Code CLI. I assume that's also how I get Foundry working in the Code tab of the Claude Desktop app?**

No, that setup is for the Claude Code CLI. Using Microsoft Foundry in the **Code** tab of the Claude Desktop app means configuring the app itself, and who does that depends on who installed it. When your organization installed Claude Desktop, ask your administrator to configure it for Microsoft Foundry. When you install the app yourself, work through the single-machine setup steps for Claude Desktop and enter the connection and model values for Microsoft Foundry.